**Decision guide: `safety_event` or `tool_decision` in Claude Code telemetry**

Claude Code once exported an OpenTelemetry event named `claude_code.safety_event`, and it has stopped doing so. Which event to build on depends on the version and platform.

**Building new monitoring for refused tool calls.** Use `claude_code.tool_decision`, the event logged when a tool permission decision is made.

**Running v2.1.312 or later.** Remove anything that waits for `safety_event`. These versions never send it, and there is no setting to enable it.

**Running v2.1.307 through v2.1.311.** Treat the event as unreliable. A session drops it at its next feature-flag refresh. Sessions that don't fetch feature flags, for example on Amazon Bedrock, Google Cloud's Agent Platform or Microsoft Foundry, can continue to send it, so records from those platforms may still arrive.

**Interpreting records from those versions.** A safety event covered cases such as these:

- A check refused a tool call or required a permission prompt, though some such calls produced no event.
- The sandbox's network proxy refused a connection or request.
- A hook blocked a result or the end of a turn.

It went out alongside the other events and had no switch of its own.

**Needing the actual command.** The safety event's own attributes contain no command text, file paths, host names, or MCP server and tool names. The record does carry the standard attributes found on every event, and those can include `workspace.host_paths` and the repository attributes. For the command or MCP tool, set `OTEL_LOG_TOOL_DETAILS=1`, find the `tool_decision` event with the same `tool_use_id`, and read its `tool_parameters`.